While answering setup questions from memory, a tax adviser states a filing threshold that differs from the figure in a document he pasted a moment earlier. The cold-start-interview skill of `legal-builder-hub`, in the anthropics/claude-for-legal repository, tells Claude to check such statements before writing them into the configuration, where a sanity check is possible. This covers rule citations, statute numbers, case names, deadlines, thresholds, jurisdictions and registration numbers.

If the answer conflicts with Claude's understanding or with something the user pasted, Claude is to surface it in this form: "You said the threshold is X; my understanding is Y — can you confirm which goes in the profile? `[premise flagged — verify]`". The skill's reason is that a wrong fact written into CLAUDE.md, the plugin's configuration file, propagates into every future output.